**Several sandbox pods are stuck in `Terminating`. Which one is my session's? (self-hosted Claude Managed Agents, Kubernetes)**

Start by listing the sandbox pods together with their nodes:

```bash
kubectl -n cma get pods -l anthropic.com/role=sandbox -o wide
```

Next, for every pod in `Terminating`, search the logs of its `fetch` container for the line with the session ID. Replace `cma-sandbox-x7k2p` with the pod's name:

```bash
kubectl -n cma logs cma-sandbox-x7k2p -c fetch \
  | grep "assigned session"
```

When the output is empty, run it again with `--previous` placed right after `fetch`. Should a pod reveal no session ID even then, handle it as though it belongs to your session.